A sweep across several Claude API configurations needs no special tooling beyond a loop. The body of that loop is a script that accepts a single configuration, pushes the eval's fixed request set through it, and finishes with two figures, cost per task and pass rate. Along the way it saves what each request returned and the matching `response.usage`. In the minimal eval used for cost optimization, this script is called the runner.